**How to connect an AWS IAM role to Claude Tag**

An AWS role connection lets Claude sign in to an IAM role in your account with a short-lived identity token, so no access key is stored in Claude. You need to be an organization Owner or an admin with full Claude Tag management permission. The role must already exist in the standard AWS partition, because roles in AWS GovCloud (US) and AWS China can't be connected.

1. In the admin settings sidebar, open **Federated agent access** under **Claude Tag**. In **Cloud roles**, click **Connect an AWS role**.
2. Paste the role's ARN into **Role ARN**, for example `arn:aws:iam::123456789012:role/ClaudeTag`. The connection takes its name from the role.
3. Fill in **Allowed AWS hosts** with the hosts Claude needs, plus `sts.amazonaws.com` for the first verification, which you remove once that check passes. Each entry has to end in `.amazonaws.com`. AWS hosts serve every AWS account, so choose them carefully. To revise the list later, open **Edit connection** from the connection's row on the **Claude's connectors** tab.
4. Select **The role's trust policy requires the subject prefix shown above**, which enables **Connect role**. The subject prefix is the start of every token subject for your organization. Select the checkbox only when the trust policy pins `sub` to one or more full subjects under that prefix, or to the prefix followed by `*` under `StringLike`.
5. Pick a bundle from **Access bundle**, or click **New bundle** if the dialog shows it, enter a **Bundle name**, and click **Create bundle**. Then click **Connect role**.

The bundle holds the connection and decides where it is used. Each role can be connected in only one bundle, and Claude uses it in that bundle's channels, within the limits for channels with guests and Slack Connect channels. A bundle created in this dialog applies nowhere until you choose places for it.